When an MCP (Model Context Protocol) tool handler throws, the model reads the error as the text of the tool result, so the message should say how to recover. Anthropic's mcp-builder example for TypeScript SDK v2 handles this per HTTP status. A 401 says to check the API key, a 403 reports that permission is denied for that resource, a 429 says to wait a minute, and unlisted statuses report the code. A 404 names the tool that supplies valid IDs:

```typescript
case 404:
  return "Not found. Check the ID; example_search_users returns valid user IDs.";
```

The mapping is the function `httpErrorMessage`.